**Three dates that decide how Claude Enterprise search treats your content under CMEK**

In a Claude Enterprise organization, a customer-managed encryption key (CMEK) is a key that the customer supplies to encrypt data such as chat content. Its relationship with the search index is easiest to learn as a calendar with three marks on it.

*The day the key is added.* Adding the key doesn't switch it on immediately: it takes effect up to a day later. Content added on that day might be missing from search until it's next updated.

*The moment the key takes effect.* This mark divides the index in two. A chat or project file that is added or updated afterward is indexed under your key. Anything indexed earlier stays under Anthropic's key until it's updated or deleted. Because that older index content isn't under your key, revoking your key doesn't lock it.

*December 10, 2026.* This date matters only to organizations that added their key before it. For them, content added between key setup and December 10, 2026 might not appear in search until its next update. An organization that adds its key on or after that date doesn't have this window, though the caution about the day of key setup still applies.

The marks answer two different questions. The second one tells you whose key protects an item's index entry. The first and third tell you whether an item might be absent from results. When a member can't find something recent, compare the date it was added with the day the key was added and, for a key that predates December 10, 2026, with the span up to that date. A match is a possible cause, and the gap might last only until the item is next updated.